Commercial growers use a greenhouse-control system with a troubleshooting agent on the Claude API. The agent has tools to read sensor histories and valve settings. An engineer drafting the first eval case knows the planted fault, a stuck vent schedule in zone 3, and has to decide what the prompt should say.

A well-built diagnose-or-fix case gives the agent the symptom: only what a user would plausibly report. A grower would write, "The tomatoes at the back keep wilting in the afternoon." The case prompt should be that message, and the agent is left to fetch everything else, including the temperature history and the schedule.

Had the engineer pasted in the zone 3 log entry, the case would test whether the model can read a hint. Keeping it out of the prompt lets the case test whether the agent finds the fault.